`setPrivilege` is the host-only chat client method in the Zoom Video SDK for Web that changes the chat privilege, meaning what chat is allowed. It is awaited and takes a `ChatPrivilege` value imported from `@zoom/videosdk`: `All` allows all chat, `NoOne` disables chat, and `EveryonePublicly` limits chat to public messages.

```javascript
await chatClient.setPrivilege(ChatPrivilege.All);              // Allow all chat
await chatClient.setPrivilege(ChatPrivilege.NoOne);            // Disable chat
await chatClient.setPrivilege(ChatPrivilege.EveryonePublicly); // Public only
```